Readers may take "Built for healthcare" to mean HIPAA compliant, so that line needs clarifying or qualifying. They may read customer logos displayed without context as endorsements, and here "Trusted by..." suggests more than the acceptable "Customers include...". From "Finally, a secure alternative" they may infer that competitors are insecure, which the rewrite "Finally, security you can verify" addresses. These are the examples of implied claims given by marketing-claims-review, a skill in the product-legal plugin of Anthropic's claude-for-legal repository.